When an AI agent needs guidance on authenticating with Mastercard's APIs, three tools return the relevant guides. `get-openfinance-integration-guide` covers Open Finance, `get-oauth20-integration-guide` covers OAuth 2.0, and `get-oauth10a-integration-guide` covers OAuth 1.0a. All three belong to Mastercard Developers, the plugin in the Claude marketplace that connects an AI assistant to Mastercard's developer platform.